**Keep fast fragments or keep server validation**

A Go developer adding a `search_database` tool to a streamed Claude API request has a choice to make. Wanting fragments immediately means setting `eager_input_streaming` and writing validation at the top of `run`, because Go struct tags allow an absent required field through. Preferring not to write that check means omitting `eager_input_streaming` on this tool. Java annotated classes and Ruby `BaseTool` have the same gap and the same two remedies, which also apply to TypeScript `betaTool()` and PHP `BetaRunnableTool`, where `run` gets whatever was parsed.